One library for calling the Claude API from C# goes by two identifiers, depending on where a developer looks. For adding it to a .NET project, the place is NuGet and the name is a single word:

```bash
dotnet add package Anthropic
```

Its listing is https://www.nuget.org/packages/Anthropic. On GitHub, the identifier is longer and the owner name ends in an "s": `anthropics/anthropic-sdk-csharp`. That repository and that package are the Anthropic C# SDK.